**`inferenceGatewayBaseUrl` (Claude Desktop on 3P)**

`inferenceGatewayBaseUrl` is a string key, available since Claude Desktop 1.2581.0, that holds the full URL of the inference gateway endpoint for Claude Desktop on third-party (3P). It is origin-pinned, meaning that a URL delivered by a bootstrap server must share the origin of `bootstrapUrl`, or Claude Desktop drops it. Setting `bootstrapOidc` lifts that limit. Values set in an MDM profile, the local configuration file or the Enterprise Admin Console are not subject to it.